Hostinger Connector, a plugin for Claude Code, includes one-prompt deployments among its key features. A single request can deploy a static site, a Node.js app (with the build done on Hostinger), a full WordPress site import, or a WordPress plugin or theme. The plugin also deploys static and PHP sites on Hostinger's Agency Plan.